Tom uses Claude Pro on his work email for his photography agency's business and also for planning a novel. He is about to set up a shared plan for his staff, but he wants his existing chats to stay where they are and his own subscription to keep running.

The Claude Team plan has an option for this. In the team-creation flow, he checks the box "Keep your personal account separate". He must do it before completing the upgrade, because when that box is shown, the default is to upgrade the existing organization in place, and content moved into an organization can't be moved back.

With the box checked, a new workspace is set up for the team. His existing chats and projects stay in his personal account, his individual subscription stays active, and his personal data remains in the individual account instead of moving into the Team organization.